# Annotated commit history: one team's settings for self-hosted Claude Managed Agents

A team keeps the settings file of its self-hosted Claude Managed Agents servers under version control. The servers use `store.backend: postgres`. These commit messages, oldest first, record why each value changed.

**"Store file contents in S3."** We set `files.store.backend` to `s3` and named the bucket in `files.store.s3.bucket`. We also set `files.store.s3.region`. It defaults to the value of `AWS_REGION`, but our hosts don't set that variable, so the region is required. For comparison, `gcs` takes `files.store.gcs.bucket`, and `azure` takes `files.store.azure.account` together with `files.store.azure.container`. None of those has a default, and all three cloud backends need `postgres`.

**"Raise the MCP timeout to 8m."** Our report-building MCP tool runs for about six minutes. The server was giving up on it at the `4m` default of `limits.mcp_call_timeout` (`CMA_LIMITS__MCP_CALL_TIMEOUT`).

**"Allow 128 event streams per session."** Viewers of a live demo got `429` errors. `limits.max_streams_per_session` (`CMA_LIMITS__MAX_STREAMS_PER_SESSION`) allowed the default `64` open streams on each server for one session and its threads. We chose `128` over `0`, which means no limit.

**"Disable dynamic workflows."** We set `workflows.enabled` (`CMA_WORKFLOWS__ENABLED`) to `false` so that agents couldn't start workflow runs.

**"Revert: disable dynamic workflows."** The previous change reached further than intended. With `false`, agents that have workflows can't start sessions at all. The value is back at its default of `true`.